**Q: `ZOOM_REDIRECT_URI` in the Zoom plugin: when is it needed, and where does the value come from?**

It is required for user-level OAuth. The OAuth environment variables reference in the Zoom plugin for Claude, part of the partner-built directory of Anthropic's knowledge-work-plugins repository, lists `ZOOM_REDIRECT_URI` among its standard `.env` keys and describes its use as the authorization code callback. You find the value in Zoom Marketplace, under the OAuth redirect/allow list. Its requirement is conditional, unlike `ZOOM_CLIENT_ID` and `ZOOM_CLIENT_SECRET`, which the reference marks as required outright. The same reference recommends the Authorization Code flow when an app acts on behalf of a Zoom user.